Two nonprofit staffers, Lena and Marcus, have an hour to finish a fundraising one-pager. They plan to get on a call and both rearrange the layout at once, as they would on a shared whiteboard.

Their one-pager lives in Claude Design, where Claude generates a design on a canvas and people refine it. Sharing is supported: the owner clicks "Share" and picks who can open the design and what they can do, and people it's shared with can view, comment on or edit it. Simultaneous work is the weak spot. Multi-person editing, meaning two or more people editing a design project at the same time, is still basic and may not work reliably.

With a deadline close, they can avoid the limitation by taking turns. Lena edits while Marcus watches and leaves comments, and they swap when she finishes her part.